Before a Claude for government organization can define, change, or remove its own seat tiers (known as self-managed tiers), its tenant has to allow organizations to manage their own seat tiers. A tenant administrator controls that setting. With it enabled, an owner goes to **People > Tiers**, clicks **New seat tier**, and fills in the form. An owner who still sees no such button with the setting enabled should get in touch with the organization's Anthropic representative.